**Getting a single email and its recipients into Mailchimp**

A standalone email bound for Mailchimp is composed by Claude in the owner's voice and stored as content, bypassing Mailchimp's campaign planner. The planner reportedly handles only email-plus-SMS-plus-social plans and turns down single campaigns, so such a refusal isn't presented to the owner as something having failed. Recipients come from the CRM or a file the owner supplies, because the audience list counts as unreadable until a call really returns it. Both instructions, and the description of the planner's behavior, come from outreach-composer in Anthropic's small-business plugin.